Bug reports, as the Claude Cookbooks issue guidelines define them, cover four kinds of problem in the anthropics/claude-cookbooks repository on GitHub. The first is broken links or missing files. The second is code that doesn't execute properly. The third is incorrect or outdated information, and the fourth is missing dependencies or setup issues. This list appears under the Bug Reports heading of `.github/ISSUE_GUIDELINES.md`.